Anthropic's article "What are the key benefits of transitioning to agentic coding for software development?" names three kinds of work that can be delegated to AI agents: complex refactoring, performance optimization and security audits. These tasks typically require senior expertise. The delegation it describes keeps the developer involved, reviewing and guiding the approach. The article links this to agents' resilience on problems where the solution path isn't obvious.